Get chat messages, among the Compliance API chat endpoints, is the right call for a chat in the unified Claude experience, because it covers the part that ran in the cloud. The remote session list, available to Claude Enterprise organizations, also returns the sessions that such a chat continues in, marked `cowork_remote`. An export of both chats and remote sessions thus holds most of that work twice. Keep both records, since each can contain content that the other lacks.